**`requireRole` and `requireScopes` on one route**

The Zoom plugin's authorization-patterns reference stacks two example middlewares on a single Express route in a developer's backend. `requireRole(['admin'])` checks the caller's application role, and `requireScopes(['user:write:admin'])` then checks that the access token carries that scope. Only admins whose token has `user:write:admin` reach the handler that deletes the user.

```javascript
app.delete('/api/users/:id',
  requireRole(['admin']),
  requireScopes(['user:write:admin']),
  async (req, res) => {
    // Only admins can delete users
    await deleteUser(req.params.id);
    res.json({ success: true });
  }
);
```